**How do I word a prompt so Claude uses its whole context on a huge task but doesn't get caught with unsaved work?**

Prompt Claude to complete components efficiently before moving on, and tell it that using the full context is welcome. Anthropic's sample prompt for tasks that span multiple context windows reads:

```text
This is a very long task, so it may be beneficial to plan out your work clearly. It's
encouraged to spend your entire output context working on the task - just make sure you
don't run out of context with significant uncommitted work. Continue working
systematically until you have completed this task.
```

It asks for four things: a clear plan, full use of the output context, no significant uncommitted work when context runs out, and systematic progress to the end.